`VERDICT`, `REVIEW-RUN-COMPLETE` and the exit code are the scheduler-facing output of `scheduled_review.py`, the Claude Cookbook's unattended reviewer on the Claude Agent SDK for Python. The line `VERDICT: ok` or `VERDICT: concerns` answers for the repository. `REVIEW-RUN-COMPLETE` prints only after a successful run, and a non-zero exit marks every failure. An unattended review reports to a program, so fixed lines and exit codes are the right form. Anchor greps at the start of the line:

```
grep '^REVIEW-RUN-COMPLETE' /srv/reviewer/review.log
```